Teams in an escape room ask a Claude hint bot for help every few minutes, with long silences while they work a lock. The developer needs to know how long the server remembers a game, and plans a nightly job to clear finished ones.

The bot uses message threads, a beta feature of the Claude Messages API (header `message-threads-2026-08-12`). A thread expires 5 minutes after its last request, and each response that the API stores restarts those 5 minutes. Hints four minutes apart can keep it alive; a longer silence ends it, and the next continue request returns a 404 with `thread_not_found`, after which the bot resends the conversation from its own copy in a new create request.

The nightly job can't be written, since no API lists, reads or deletes a message thread. The API deletes one no more than 1 hour after its last use.